During online trivia nights, Devon's host app needs to post each question to the whole room and occasionally send one player a quiet hint. The app is a C++ program on the Windows Zoom Video SDK, and both jobs belong to the chat helper. According to the video-sdk skill in the partner-built Zoom plugin from Anthropic's knowledge-work-plugins repository, the helper is the `IZoomVideoSDKChatHelper` singleton, the one instance for chat, which comes from `sdk->getChatHelper()`.

```cpp
IZoomVideoSDKChatHelper* chatHelper = sdk->getChatHelper();

chatHelper->sendChatToAll(L"Hello everyone!");
chatHelper->sendChatToUser(user, L"Private message");
```

Questions go out with `sendChatToAll`, which messages everyone, and hints go out with `sendChatToUser`, which sends a private message to the given user. To read the players' answers, Devon overrides `onChatNewMessageNotify` in his delegate, the class implementing `IZoomVideoSDKDelegate`, because chat events arrive in that callback.